A meal-kit company has just acquired a competitor. One engineering team builds on AWS, the other on Microsoft's cloud, and a data group works on Google Cloud. The architect wants all of them to use one model for recipe-substitution suggestions, without anyone changing cloud vendors.

Claude Opus 5 (`claude-opus-5` on the Claude API) covers every group. From its launch on July 24, 2026, it was available on five platforms:

- the Claude API
- Claude in Amazon Bedrock
- Claude Platform on AWS
- Claude Models on Google Cloud (Google managed)
- Claude in Microsoft Foundry

The AWS team has two routes to choose from, Claude in Amazon Bedrock or Claude Platform on AWS. The acquired team uses Claude in Microsoft Foundry, the data group uses Claude Models on Google Cloud (Google managed), and prototypes can call the Claude API directly.